**Q: Whenever I use `/rename` in Claude Code, my terminal tab title changes and ruins my tab labels. The progress bar bugs me too. Fixes?**

For the tab title, use `terminalTitleFromRename`. This Claude Code setting can stop both the `/rename` command and the `--name` flag from changing the terminal tab title.

The progress bar has a separate key, `terminalProgressBarEnabled`, which can hide the terminal progress bar in terminals that support it.

You can place these two settings in any settings file. The options are the user file `~/.claude/settings.json`, the project file `.claude/settings.json`, the local file `.claude/settings.local.json`, and managed settings deployed by an organization.